Text typed into a shell command can be run by the shell, and that includes labels and values that were retrieved for a chart. To avoid this, such data is read from a file and is never retyped on the command line. Claude receives this instruction from the graphing skill of the claude-tag-data-viz plugin, published in the GitHub repository anthropics/claude-tag-plugins.